**How far agent configuration overrides reach for MCP servers**

Agent configuration overrides, supplied when a session is created in Claude Managed Agents (beta), can replace MCP servers for two kinds of agent. One is the agent that the session runs. The other is its `self` copies, which come from listing `{"type": "self"}` in a `predefined_agents` list so that copies of the agent can do the work. Agents referenced by ID in those lists are unaffected and keep the MCP servers declared in their own definitions.